Late on a Thursday, Daniel receives a long PDF about a company for sale, along with a data pack. His usual routine as a deal analyst is to scroll page by page and type revenue and margin figures into a blank spreadsheet. Claude for Financial Services can take over that step: it extracts financial data from PDFs and documents, such as CIMs, PIBs and data packs, into structured Excel formats. Daniel gives Claude the PDF and the data pack and asks for the financial figures laid out in an Excel spreadsheet. Claude can process multiple documents in a single request, so both can go in together, although large files or numerous documents may exceed Claude's input limit.